Tomás handles IT operations at a manufacturing company. When developers ask to add a tool, he records which outside services it connects to. A front-end developer wants to add DevExpress's plugin for DevExtreme work in Claude, and Tomás needs to know what external address is involved.

The Dx Devextreme plugin includes a component named Dxdocs, and Dxdocs connects to api.devexpress.com. That is the address to put in his notes. Dxdocs is listed among the plugin's contents alongside its skills, which include devextreme-app-setup, devextreme-button, devextreme-chat, devextreme-checkbox, devextreme-datagrid and devextreme-datasource. The plugin is made by DevExpress and carries the Verified developer tier in the Claude marketplace, meaning Anthropic has verified the developer's identity.